Suppose a deal associate learns that one quoted termination clause in a diligence grid does not match the contract. She wants to know whether fixing that single cell is enough. Under the `/tabular-review` skill of the corporate-legal plugin (repository anthropics/claude-for-legal), it is not. When the spot-check of quotes finds one that is composed, paraphrased, reconstructed, or impossible to locate at the cited span, the skill tells Claude to do three things. It downgrades that cell to `needs_review`, the state that hands the call to a human, and writes `quote_mismatch` in the notes. It flags the whole column. It then expands the spot-check to the rest of the column rather than assuming the other rows are clean. The skill's reasoning is that one fabricated quote is enough to justify widening the check.